`:refusal` is a `stop_reason` value in the Anthropic Ruby SDK, and it is a Symbol. A Claude API message that stops for this reason includes structured `stop_details`, an object with two fields to read: `category` and `explanation`. The usual guard tests the stop reason and the presence of `stop_details` together before touching either field.

```ruby
if message.stop_reason == :refusal && message.stop_details
  puts "Category: #{message.stop_details.category}"
  puts "Explanation: #{message.stop_details.explanation}"
end
```